The second call of a Claude connector upload (experimental `io.modelcontextprotocol/files` MCP extension) is the one that runs the tool. To test it with curl after sending the file to storage, repeat the first `tools/call` request with two edits: change `"id": 1` to `"id": 2`, and add `"requestState"` beside `"name"`, using the value from the server's upload request. The server then responds with the tool's result.

```json
{"jsonrpc": "2.0", "id": 2, "method": "tools/call", "params": {
  "name": "save_to_folder",
  "requestState": "...",
  "arguments": {"folderId": "fld_8c1a", "file": {
    "id": "file-1", "name": "Q3 report.pdf",
    "mimeType": "application/pdf", "size": 41204133}},
  "_meta": {
    "io.modelcontextprotocol/protocolVersion": "2026-07-28",
    "io.modelcontextprotocol/clientInfo": {"name": "test", "version": "1"},
    "io.modelcontextprotocol/clientCapabilities": {"extensions": {
      "io.modelcontextprotocol/files": {"upload": {}, "download": {}}}}}}}
```